**Recipe: wrapping Claude Managed Agents tool approval in one PHP function**

A Managed Agents tool call can pause until the client allows or denies it. This recipe, for PHP SDK 1.0.0 or later (earlier versions need a `type:` argument on most `::with()` calls), puts the whole response in a helper.

```php
use Anthropic\Client;
use Anthropic\Beta\Sessions\Events\ManagedAgentsUserToolConfirmationEventParams;

function answerIfPaused(Client $client, string $sessionId, $event): void
{
    if (!in_array($event->type, ['agent.tool_use', 'agent.mcp_tool_use'], true)) {
        return;
    }
    if ($event->evaluatedPermission !== 'ask') {
        return;
    }
    $client->beta->sessions->events->send(
        $sessionId,
        events: [
            ManagedAgentsUserToolConfirmationEventParams::with(
                result: approve($event) ? 'allow' : 'deny',
                toolUseID: $event->id,
            ),
        ],
    );
}
```

**The two guards.** The first admits both kinds of tool-use event, so MCP tool calls are covered along with `agent.tool_use`. The second lets through only events whose `evaluatedPermission` is `'ask'`, the value that marks a call as awaiting the client's decision.

**The confirmation.** `with()` is given two named arguments. `result` holds the verdict, and `toolUseID` holds the `id` of the paused event itself.

**The missing piece.** `approve()` is not part of the SDK. Write it to put the question to a person or to apply a rule of your own. It should produce `deny` when nobody is watching the run, and it should never allow every paused call.

**Where to call it.** Invoke `answerIfPaused($client, $session->id, $event)` inside the `foreach` over the session stream, once per event. The confirmation is then sent at the tool-use event that carries `ask`. A `session.status_idle` event with stop reason `requires_action` is not the place to confirm anything, and the helper's first guard ignores it while the loop streams on.